**Q: I used to add plugins to Claude Desktop myself, and now I can't, though the ones I added before still run. My agency uses Claude for Government. What happened?**

An admin setting now controls this. Claude for Government release 2026.09.10.1 added two settings under Config > Integrations: "Let members add plugin marketplaces" and "Let members add their own plugins". They exist at the tenant, organization, and group levels, and both are off by default. Members on Claude Desktop 1.37937.0 or later cannot add plugin marketplaces or their own plugins unless an admin turns these on. Marketplaces and plugins that members already added keep working, which matches what you see. Ask an admin to turn on the setting for the kind of item you want to add.